Tasks in Claude Desktop on third-party (3P) continue to work when their virtual machine, which runs their shell commands, can't fetch security updates for its operating system. The one remaining way for that operating system to be updated is a Claude Desktop update that includes a new virtual machine version. This situation arises when a firewall blocks the Ubuntu hosts: `ports.ubuntu.com` on Arm devices, or `archive.ubuntu.com` and `security.ubuntu.com` on x64 devices.